**Q: What can an agent that a workflow defines on the fly actually access? Can it gain extra tools or skip my permission settings?**

It can't do either. In Claude Managed Agents (beta), such an agent is called an inline agent: one defined by the workflow, the multi-agent program that your session's agent writes. Its tools, MCP servers, and skills are a subset of the session agent's. It gets all of them, but the API doesn't guarantee that, so avoid building on the assumption that the full set is present.

The tools keep their permission policies when an inline agent uses them. For MCP servers, the inline agent uses the credentials that the session resolves for those servers.